# Code review: a health check that broke after an Anthropic SDK upgrade

These Python helpers read responses from the Claude API's telemetry destinations API, which manages the OTLP endpoints that receive OpenTelemetry spans. The responses were converted to dictionaries. The author upgraded the SDK and left the calls under `beta`.

```python
def last_error(destination):
    return destination["delivery_health"]["last_error"]

def deleted_id(delete_response):
    return delete_response["id"]
```

**Comment 1: why these lookups fail.** SDK and CLI versions released during the beta send `anthropic-beta: telemetry-destinations-2026-08-11`. The API still accepts that header and answers with the beta's field names, which is why this code worked before. In the upgraded versions the `beta` methods still exist but omit the header, so only the new names come back.

**Comment 2: use the new names.** The health fields moved down a level, under `traces`, and the delete response has a more specific key:

```python
def last_error(destination):
    return destination["delivery_health"]["traces"]["last_error"]

def deleted_id(delete_response):
    return delete_response["telemetry_destination_id"]
```

Apply the same change wherever the timestamps are read. They are now `delivery_health.traces.last_success_at` and `delivery_health.traces.last_error_at`.

**Comment 3: finish the migration.** Move the calls out of `beta`. If any raw HTTP client in the repository still sets the beta header, remove it there and update that client's field names in the same commit.

**Comment 4: consider the built-in alerts.** This script exists to warn us about broken export. Our organization's admins can also be emailed when deliveries to a destination keep failing or the API disables it, and when someone adds a destination or alters where or what it sends.